Priya, a platform engineer at a logistics company, runs Claude Code cloud sessions on her own servers. She needs a setup step to run after the repository is cloned and before Claude Code launches, including when a session resumes. Her draft script ends by calling whatever `claude` the PATH finds.

In Claude Code self-hosted environments (public beta on Team and Enterprise plans), the `command` lifecycle hook does this job. The runner, the process that executes sessions on her host, runs the hook after checkout each time a session starts or resumes, in place of its built-in child spawn. The hook receives the same environment as a wrapper script.

Her last line has to change. The hook should `exec` into `"$CLAUDE_RUNNER_CLAUDE_BIN"`, the runner's own binary. Exec-ing a PATH-resolved `claude` instead defeats version pinning.